**Crediting the changes inside a winning configuration**

A configuration that combines several kept changes raises the question of which ones earned the gain on the Claude API. The answer depends on how testing went: individually timed changes each have a ratio to report, while a configuration found by search is explained by the shift seen when a single change is taken out. That per-change contribution sits under four headline figures for the result: seconds, quality, cost per task and run count.